**We run self-hosted sandboxes. Do their worker machines need anything when we turn on our Claude organization's IP allowlist?**

They need to be on the list. IP allowlisting (in beta) admits covered requests only from the ranges you enter, and the workers of self-hosted sandboxes are among the networks to include, next to data centers, CI systems, offices, VPNs and proxies.

Enter the workers' public addresses, both IPv4 and IPv6. These are the addresses their traffic leaves your network from, not private ranges such as `10.0.0.0/8`. Add them before you save, because the check on the settings page looks only at your own current address and won't notice missing workers. Afterward, watch for 403 `permission_error` responses and add any address you overlooked.